`toolUseId` links a `tool_result` block to the `tool_use` block with the same `id` in a follow-up Model Context Protocol (MCP) `sampling/createMessage` request. There, `messages` holds the original user message, an `assistant` message with the calls, then a `user` message with the results. The specification's example groups several calls in one message and several results in another, and it repeats `tools`, a field for which the client MUST return an error unless `ClientCapabilities.sampling.tools` is declared. Sampling is deprecated as of version 2026-07-28 (SEP-2577).

```json
"messages": [
  {"role": "user", "content": {"type": "text", "text": "What's the weather like in Paris and London?"}},
  {"role": "assistant", "content": [
    {"type": "tool_use", "id": "call_abc123", "name": "get_weather", "input": {"city": "Paris"}},
    {"type": "tool_use", "id": "call_def456", "name": "get_weather", "input": {"city": "London"}}
  ]},
  {"role": "user", "content": [
    {"type": "tool_result", "toolUseId": "call_abc123", "content": [{"type": "text", "text": "Weather in Paris: 18°C, partly cloudy"}]},
    {"type": "tool_result", "toolUseId": "call_def456", "content": [{"type": "text", "text": "Weather in London: 15°C, rainy"}]}
  ]}
]
```